The owner of an agent's network limits hears that the operations team switched from human review of access requests to automatic review. She worries that the agent can now get more than she signed for.

Review settings cannot do that in the openshell-policy quickstart of anthropics/claude-quickstarts. Its `review.mode` can be `manual`, `auto-within-ceiling` or `claude`, and no mode lets anything past the ceiling, the file she signed that states the most access a session in an NVIDIA OpenShell sandbox may hold.

Some outcomes are the same in every mode. A proposal, meaning a rule the blocked agent asks for, is rejected when it is outside the ceiling. One that the prover cannot decide is left for a person. So is one that reaches a host and port in the profile's `revoked.txt`, the list of destinations whose access was taken back.